**Is plugin scanning opt-in?**

*I was sure security scanning for skills and plugins had to be enabled manually in Claude Enterprise. We never touched the setting, but uploads now show In review for a minute or two. Does every Enterprise org get this?*

What you're seeing matches the default. For Enterprise organizations that hadn't chosen a setting before October 2, 2026, skill and plugin security scanning is on by default, and **In review** is the label a skill carries while its scan runs.

Not every Enterprise organization gets it, however. Scanning doesn't apply to organizations that use customer-managed encryption keys (CMEK), zero data retention (ZDR), or HIPAA configurations.